One administrative step on Claude Platform cuts off a workspace's credentials almost at once and can't be reversed. Within seconds, all Developer API keys made for that workspace are archived, and organization-scoped keys lose their ability to operate there. That step is archiving the workspace. It reaches further when the target is the automatically created Claude Code workspace, since members of the organization then lose Claude Code sign-in through Console billing.